**Q: A Managed Agents session allows 25 child threads. Won't a dynamic workflow over hundreds of documents use those up and block normal delegation?**

It won't. In Claude Managed Agents (beta), threads that the server creates for a workflow run don't count toward the 25-child-thread limit. They resemble child threads in other ways: you can list, read and stream them, and their lifecycle events are cross-posted to the primary thread. They just aren't charged against those 25.

A run isn't unbounded, however. It has a thread limit of its own, and a run that goes over it ends with `result.type: "error"` and `result.error.type` set to `thread_limit_error` on `workflow_run.status_ended`.